After a long planning call, a nonprofit director named Elias asks Claude to summarize his notes. He would like the promises he made captured, but he doesn't want his list filling up with items he never approved.

The task-management skill in Anthropic's productivity plugin (anthropics/knowledge-work-plugins) covers both wishes. When summarizing meetings or conversations, Claude is told to offer to add extracted tasks of three kinds: commitments the user made (the skill's example is "I'll send that over"), action items assigned to the user, and follow-ups mentioned. The skill also sets a limit: "Ask before adding - don't auto-add without confirmation."

Following the skill, Claude would give Elias the summary and offer the candidate tasks. Nothing from the call is supposed to go into `TASKS.md`, the shared task file, until Elias confirms it.